How much does the score move when nothing has changed? Aisha, who looks after an open-source parsing library, wants that answer before she edits her review rules, so that she doesn't mistake ordinary wobble for progress.

With `/eval-builder`, the Claude Code command that tests `/code-review` on past pull requests, the method is to run the eval twice before changing `REVIEW.md`, the file that holds review rules. The two identical runs show how much the scores vary: recall (known bugs caught) and noise (average comments per review of a healthy pull request).

Both runs count toward her usage. Before each one, Claude shows the number of reviews and the run's cost limit, and the total can be higher than that limit. The command is in public beta, for Claude subscriptions, on Claude Code v2.1.346 or later.